**Q: Our coding agents write more code than my reviewers can read. Has the Claude Code team explained how it deals with that?**

It has, in the article "How the Claude Code team does code review". The piece takes up the question of how to review code at the volume agents produce it, and the team shares its own review process as the answer. That process runs from Claude verifying its own work to risk-tiered human approval, meaning that human sign-off is organized by how risky a change is. The article also comes with a checklist for adopting the process, and it is listed in the collection of top Claude Code articles on claude.com.